Before each release, a script for a plant-identification app looks up all workspaces to find the right one by name. It is denied, although its policy allows `aws-external-anthropic:*`.

The `Resource` field explains it. On Claude Platform on AWS, some IAM actions are account-scoped: they concern the whole account, not one workspace. `CreateWorkspace` and `ListWorkspaces` are examples. When a statement's `Resource` is a workspace ARN, such actions are silently filtered out, even though the wildcard would otherwise include them.

A service account that has to enumerate workspaces needs one more statement beside the workspace-scoped one:

```json
{
  "Effect": "Allow",
  "Action": "aws-external-anthropic:ListWorkspaces",
  "Resource": "*"
}
```

The script can then list workspaces, and `CreateWorkspace` stays ungranted because the added statement does not name it.